**What must exist in Azure or Google Cloud for Claude to run in a GitHub workflow**

A Foundry resource with a deployed Claude model is what an organization needs in order to run Claude Code GitHub Actions through Microsoft Foundry. The equivalent on Google Cloud has two parts: the project must have the Agent Platform API turned on, and it must have access to Claude models. A project that meets both conditions satisfies the model-access prerequisite for using Google Cloud's Agent Platform as the action's provider.